Giving up loudly after a fixed number of attempts keeps Python code from looping endlessly on a Claude API turn whose server-side tools (web search, code execution) keep hitting the iteration limit. Each pass appends the response as an assistant message and resends, adding `container=<last container.id>` once a container exists. The condition being tested is `stop_reason == "pause_turn"`.

```python
for _ in range(5):
    if response.stop_reason != "pause_turn":
        break
    messages.append({"role": "assistant", "content": response.content})
    response = client.messages.create(
        model="claude-opus-5-6", max_tokens=16000, messages=messages, tools=tools
    )
if response.stop_reason == "pause_turn":
    raise RuntimeError("giving up: turn still paused after 5 resumes")
```